"The Go-To-Market Performance company" is how a Claude marketplace listing characterizes Seismic. The phrase appears on the page for a plugin aimed at sellers, where it explains which company the product belongs to. That product is Highspot by Seismic, which the listing presents as part of Seismic and tags with the line "Search, share content, and take action to win deals."